**Q: I already pinned Claude in Outlook. I went to More apps, right-clicked Claude and chose Pin. So why does the pane still disappear when I switch messages?**

You used the other Pin. The Pin command under More apps does only one thing: it keeps the Claude button on the ribbon and on the action bar so it is easy to reach. It has no effect on whether the Claude for Outlook pane stays open. For that, open the pane and select the pin icon at the top of it before sending a request. That pin icon is what holds the pane open while you move between emails, so Claude can carry on.